Two decisions have no way back on Claude Platform on AWS. After a workspace receives its **AWS region**, the value can't be edited, and after a customer-managed encryption key is attached, it stays attached for good. Irreversible choices like these are why Anthropic tells teams to plan first when they set up Enterprise Frontier Safeguards, which is in beta.